**Q: How do I keep bypass permissions mode from showing up as a choice in Claude Code's VS Code mode picker?**

Set `permissions.disableBypassPermissionsMode` to `disable`. Claude Code 2.1.69 made the permission mode picker in VS Code respect that setting, and when its value is `disable`, bypass permissions mode is hidden from the picker. The picker reads the value from your effective Claude Code settings, which include managed/policy settings. As a result, a `disable` value that takes effect through managed or policy settings hides the option as well.